Quality lead Amara looks after everything around the code: a pytest suite, CircleCI pipelines, tickets tracked in Jira and an OpenAPI description. She asks whether those surroundings matter when Claude Code suggests automations.

They do in the `claude-automation-recommender` skill, part of the claude-code-setup plugin in Anthropic's anthropics/claude-plugins-official repository. During codebase analysis, testing setups (Jest, pytest, Playwright configs) inform testing hooks, which are automatic actions on tool events, and subagents, which are specialized reviewers or analyzers that run in parallel. CI/CD with GitHub Actions or CircleCI points to the GitHub MCP server, an MCP server being an external tool integration. References to Linear or Jira point to an issue tracker MCP. Docs patterns such as OpenAPI, JSDoc or docstrings inform documentation skills.

Each of Amara's four items is therefore a signal that the skill tells Claude to capture before generating recommendations.